**Primary model selection and background tasks on Agent Platform**

A primary model selection in Claude Code on Google Cloud's Agent Platform, formerly Vertex AI, also decides where background tasks such as session title generation run. Choosing a model with `--model`, `ANTHROPIC_MODEL` or the `model` setting sends background tasks to that model, and so does starting the session on the model set with `ANTHROPIC_DEFAULT_MODEL`. Setting `ANTHROPIC_DEFAULT_OPUS_MODEL` while leaving `ANTHROPIC_DEFAULT_SONNET_MODEL` unset counts as a selection too, because a project that steers its own Opus may not have the built-in Sonnet model enabled.